**Q: I have a Managed Agents agent that's fine for nearly everything, but one run needs a different system prompt. Must I create a second agent for that?**

You don't have to. In Claude Managed Agents, `model`, `system` and `tools` are set on the agent object, but a session can override them using the `agent_with_overrides` form of the session's `agent` parameter. In the Anthropic Python SDK, that is the `agent` argument of `client.beta.sessions.create`.

The override applies to that session only. It suits a single run that needs another system prompt, model or tool set. An existing agent is still needed, because every session requires one, so the flow begins with `client.beta.agents.create()` whether or not you override anything afterward.